Priya leads a small backend team and wants a short list of the previous day's worst errors waiting each weekday morning, without keeping a server running to produce it. The Sentry triage quickstart, at `managed-agents/sentry` in the `anthropics/claude-quickstarts` GitHub repository, is built for this job. It is a scheduled Claude Managed Agents deployment. A cron schedule, `0 9 * * 1-5`, starts a Managed Agents session on Anthropic's platform. The session searches Sentry through Sentry's hosted MCP server, ranks the last 24 hours of issues and, when Seer is available, asks it for root-cause analysis. Seer is optional. The agent writes a one-page report to `/mnt/session/outputs/TRIAGE_REPORT.md`. No host process stays running on Priya's side, because the schedule and the Sentry credential both live on Anthropic's platform.